A fresh Python project that will call Claude Platform on AWS may need a virtual environment before anything else. Externally managed interpreters, Homebrew Python on macOS among them, can reject `pip install` with the PEP 668 error `externally-managed-environment`, and an activated virtual environment is the fix. These commands prepare one and then install the SDK:

```bash
python3 -m venv .venv && source .venv/bin/activate
pip install -U "anthropic[aws]"
```

Application code then writes `from anthropic import AnthropicAWS` to get the platform's client class, `AnthropicAWS`, which is in beta.